# Troubleshooting: problems the browser and computer SDK toolsets don't catch

These entries apply to the beta browser and computer toolsets in the Anthropic Python and TypeScript SDKs. In each case the fix belongs in the driver, the code you supply to operate the browser or desktop.

## The API rejects a browser state report

**Cause:** The state report, which comes from the `_browser_state` method in Python or `browserState` in TypeScript, broke a rule about tabs. The SDK performs no uniqueness check on tab IDs and no check on the number of tabs. It also does not always verify that one tab is active. A bad report can therefore pass through the SDK and be refused by the API.

**Fix:** Inspect the tabs your driver reports. Look for repeated IDs, a tab count that breaks the API's rule, and a report that lacks one active tab.

## The API rejects a desktop screenshot

**Cause:** The image exceeds the limits of the model in the request. Images from a computer toolset are not resized by the SDK, and the API refuses any that are over the model's limits.

**Fix:** Size the image to fit those limits before your driver returns it.

## The browser shows a site that the URL policy forbids

**Cause:** The page was not opened by a `navigate` call. The URL policy (`url_policy` in Python, `urlPolicy` in TypeScript) is consulted only for `navigate`. A link that Claude clicks, a redirect, or any other way of opening a page goes unseen by the policy, and so do the requests that a page makes on its own.

**Fix:** Intercept requests in the driver so those routes are checked as well.